Order matters when wiring up Claude Managed Agents (beta) in the Anthropic C# SDK, since a session points at resources by ID and those IDs exist only after creation. The environment and the agent are made first, and the session is started last with `client.Beta.Sessions.Create`.

```csharp
var environment = await client.Beta.Environments.Create(new()
{
    Name = "my-dev-env",
    Config = new BetaCloudConfigParams { Networking = new BetaLimitedNetworkParams() },
});
var agent = await client.Beta.Agents.Create(new()
{
    Name = "Coding Assistant",
    Model = new BetaManagedAgentsModelConfigParams { ID = "claude-opus-5-6" },
});
var session = await client.Beta.Sessions.Create(new()
{
    Agent = agent.ID,
    EnvironmentID = environment.ID,
});
```